**I figured the grader for a Claude Managed Agents outcome just emits a score, and I'd have to relay the problems to the agent myself. Is that how it works?**

It works differently on both counts. The grader, which is the evaluator that Claude Managed Agents (beta, header `managed-agents-2026-04-01`) sets up for an outcome, returns an explanation. That explanation either summarizes which rubric criteria passed and which failed, or confirms that the artifact satisfies the rubric. You don't relay it: the feedback is handed back to the agent for its next iteration. If a financial model misses a criterion about including a sensitivity analysis, the agent learns of that failure before it revises.